**Questions and answers: the April 2026 Claude Code desktop app**

*Which plans include the redesigned app?*
When Anthropic released it on April 14, 2026, the redesigned desktop app was available to all Claude Code users on Pro, Max, Team and Enterprise plans. It was also available via the Claude API.

*I already have the desktop app. Do I need a fresh download?*
No. Existing users update the app and restart it. Downloading is the route for people who do not have it yet.

*Will my Claude Code plugins behave differently than in the terminal?*
They will not. The desktop app has parity with CLI (command-line interface) plugins. Plugins that your organization manages centrally and plugins that you installed locally both work exactly the way they do in your terminal.

*Can I ask Claude something in the middle of a task without steering the task off course?*
Yes, with a side chat, which is a conversation branched off the main one. Press ⌘ + ; or Ctrl + ; to open it. Context flows in one direction only: the side chat draws on the main thread and contributes nothing back, a design meant to avoid misdirecting your tasks.

*Why did a session archive itself?*
Its pull request merged or closed. In either case the session archives itself, so that the sidebar, where sessions are listed, stays focused on live work.